**`/resume` in my Claude Desktop SSH session shows "Only recent sessions that ran on Amazon Bedrock are listed." My long-running session isn't there. Why, and how do I get back into it?**

A saved session can be missing from the list, with that message showing, in these cases:

- The folder has many newer session files.
- The session's file is over 64 MiB.
- The file is too slow to check.
- The file holds a reply from another provider.

To continue the session, resume it in a terminal on the host instead of through Claude Desktop:

```bash
claude --resume
```